Claude was starting to be used outside the lab at Bristol Myers Squibb (BMS), according to Anthropic's customer case study on the pharmaceutical company. BMS operations teams were beginning to query HR software and IT service management systems in plain language. They did so without relying on engineering teams. The case study described this use as just beginning.